**Q: If a task's Summary says "N/A" in the Claude Cookbook tool evaluation report, that means the task failed, right?**

No. A Summary of "N/A" and a correct result can appear together. In the sample report of the "Tool evaluation" Python notebook (published September 10, 2025), one task asked for the surface area of a sphere with a volume of 500 cubic meters. Its Summary, the field that normally holds the agent's description of its steps, read "N/A". The task was still marked ✅, with `304.65` as both the Ground Truth Response and the Actual Response. Its Feedback field was also filled in, with comments on the calculator tool's missing documentation and unsupported functions. To see whether a task passed, read the Correct field.